**What AI Fluency for Scientists (beta) teaches**

AI Fluency for Scientists (beta), a Claude Academy course, sets three learning outcomes. By the end, learners can get help analyzing sensitive data without sharing the data itself. They can ask for answers that are checkable, with the code, assumptions and sources shown. They can also hand off a whole workflow and test whether the result can be trusted.